**`Select` in a Claude Code mod**

`Select` is the interface element that lets the user of a Claude Code mod pick one of several options. It runs `onSelect` with the picked option's `value`. In this JavaScript, the variable `picked` keeps the choice:

```javascript
let picked = 'md'

Select({
  key: 'format',
  label: 'Format',
  value: picked,
  options: [
    { value: 'md', label: 'Markdown' },
    { value: 'html', label: 'HTML' },
    { value: 'txt', label: 'Plain text' },
  ],
  onSelect: (value) => {
    picked = value
  },
})
```

Picking "HTML" passes `'html'` to the callback, since the callback receives the `value` and the user sees the `label`.